A fast-growing education software startup has outrun its small engineering team, and the founder needs a firm that can advise on technology and also carry a product through its whole life, from design onward. 3Pillar Global offers technology consulting and full-lifecycle software development aimed at high-growth companies. It is a Select-tier service partner on the Claude Marketplace, where organizations find experts to help roll out Claude. According to its listing, 3Pillar Global works at the intersection of product engineering and cognitive computing, and delivers intelligent software, data and AI, and cloud solutions. A growing startup like this one belongs to the high-growth group that 3Pillar says it serves.